Proactive unlink detection comes in two forms for a product on Linked billing (Claude Platform OAuth, beta). The before-you-bill form checks a customer's link status at the moment they start something in your product that bills them. The scheduled form goes through every customer and keeps your product's view of who's linked current. Frequency is a trade-off: each increase in how often you check surfaces an unlink sooner and adds to the number of requests you make.